# Design note: what runs as you during a plugin eval in CI

Our CI job runs `claude plugin eval`, the Claude Code command (v2.1.269 or later) that scores a plugin against test cases, using real model calls on our account. This note records which parts of a run execute with the invoking user's identity and how we configure each one.

**Scaffold scripts.** A case can build fixture files or a git repository with a Bash script kept in the case directory and named in `context.scaffold_script`. Claude Code executes it only when `--scaffold` is passed, and then as the user, outside the agent's sandbox. We pass the flag for suites our organization wrote and for no others.

**Substitute MCP servers.** The default is for Claude Code to register substitutes under the plugin's server names. Tools that have a mock file reply from it and are permitted with no `--allow-tools` grant, and Claude cannot use tools that lack one. This is not isolation for the plugin itself, which still runs as the user.

**Real MCP servers.** Two flags start real processes. `--allow-real-servers` starts each unmocked server and leaves mocked tools answering from files, while `--mocks off` ignores `mocks/` and starts all declared servers. In both modes the processes run as the user, outside the run's sandbox, and their tools must be granted with `--allow-tools`. Our CI job passes neither flag.

**Repeatability.** Mocks marked `type: agent` are answered by a judge model, so their replies vary. Once a recorded answer is copied into its `.replay/<server>/` directory, subsequent runs serve the identical call from that recording without calling a model. We commit `mocks/.replay/` together with the rest of `mocks/` so that CI runs repeat.